**I'm new to the Claude API and got only part of the model list back. How do I ask for the next batch?**

Use the cursor that the response hands you. List Models (`GET /v1/models`) returns a top-level `last_id`, which is the ID of the final entry in the `data` array. Send that value as the `after_id` query parameter, and you get the page that comes immediately after that model.

```bash
curl "https://api.anthropic.com/v1/models?after_id=$LAST_ID" \
    -H 'anthropic-version: 2026-10-21' \
    -H "Authorization: Bearer $ANTHROPIC_API_KEY"
```

Here `$LAST_ID` holds the `last_id` from the previous response. The field's type is string or null, so check for null before building the URL. A page holds 20 models by default.